**Does the order of `app.connect()` and `app.registerTool` matter in an MCP App view?**

My habit with SDKs is to connect first and wire things up afterward. I planned to do the same in my MCP App's view script for Claude: connect, then register all my tools.

**Answer:** Reverse that. Call `app.registerTool` before the script calls `app.connect()`. Registering first means the view, which is the rendered instance of your app's UI, declares the `tools` capability at the moment it connects.

In practice the script creates the `App`, registers its app tools (the actions Claude can call to change what's on screen), and ends with:

```ts
await app.connect();
```

`app.registerTool` requires `@modelcontextprotocol/ext-apps` 1.7.0 or later, and app tools aren't available in every organization or conversation.